**Q: Our AWS role for Claude Tag's federated agent access is failing, and the `AssumeRoleWithWebIdentity` event in CloudTrail has an error code that's neither `InvalidIdentityToken` nor `AccessDenied`. Could Claude be sending a bad token?**

Look the code up in AWS's STS documentation, which describes the other error codes. To rule out the token, verify two groups of settings. The IAM OIDC identity provider needs the URL `https://identity.anthropic.com/agents` and an audience list that includes `sts.amazonaws.com`. The trust policy needs condition keys that start with `identity.anthropic.com/agents:`, an `aud` condition of `StringEquals` on `sts.amazonaws.com`, and a `sub` condition that matches the token's subject. If both the provider and the trust policy check out, Claude's token itself is fine.